**Q: We're an Infor shop running CloudSuite/LN. Since Claude for Manufacturing supports Infor M3, that connector should cover us, shouldn't it?**

No. The known-systems reference in the `custom-connector` skill says Infor CloudSuite/LN is not covered by the M3 connector. It sits at Tier 3 of the access ladder, reached by REST APIs through Infor ION. Infor M3 is a Tier 1 supported connector that uses the company's own M3 MCP server, one per M3 tenant. The plugin treats M3 as read-only even though that server exposes writes. If an Infor M3 tool call returns an error, the reference instructs Claude to tell the user and fall back to a file export.